**Briefing: data terms for a Binder Gauntlet session**

*Subject.* Binder Gauntlet, the binder-design skill in Anthropic's anthropics/life-sciences repository, runs under a program grant. The terms below are as its guide states them.

*What reaches the model.* Under the organisation's program terms, a session sends three things:

- the user's prompts;
- the files Claude opens or writes, including target files, `TOOLS.md` (the file that tells Claude how to call each tool), job scripts, result tables, the report and the dossier;
- any job output that Claude reads.

The design and prediction tools run on the user's own machine or cluster. Once their weights are in place they make no network calls, and cluster jobs need no egress.

*Processing and retention.* Processing takes place on Anthropic's first-party service. Anthropic retains program usage for 30 days on every program surface. Zero data retention is not available, and an existing zero-retention or custom-retention agreement does not apply to usage under a grant. Program usage is never used for model training or product improvement.

*Review.* Automated systems screen usage, and people at Anthropic review flagged activity only, in rare circumstances. Usage is also monitored against the scope that the organisation declared. If something looks out of scope, Anthropic notifies the admin, who has one week to explain, narrow the scope or dispute it.

*Excluded material.* The guide says not to send patient-derived sequences or data, protected health information (PHI), sequences or structures the user has no right to process, or anything outside the declared use case. During the beta, no Business Associate Agreement (BAA) covers the program. PHI workloads are therefore out of scope, and an organisation set up under a BAA cannot receive a grant.